Lucía, a student learning backend development, reads each command Claude Code proposes because that is how she picks up shell skills. She wants those commands restricted in where they write and which servers they contact, but she doesn't want to lose her approval prompts.

Bash sandboxing in Claude Code gives her the restrictions, and the sandbox mode **Sandbox commands, with regular permissions** keeps her in the loop. A sandbox mode sets how often Claude Code asks for approval of sandboxed commands. In this one, Claude Code asks as her permission rules and permission mode say. It is the mode to pick when you want to keep reviewing commands, and it is the default.

Lucía types `/sandbox`, selects that option on the **Mode** tab, and sees `✓ Sandbox enabled with regular bash permissions`.